Going from prototype to launch in days rather than months is the timeline Anthropic claims for teams that get a performance-tuned agent harness together with production infrastructure. A harness is the scaffolding that calls the model and executes its tools. Anthropic delivers both parts through a suite of composable APIs meant for building production-grade agents and deploying them, and that suite is called Claude Managed Agents.